Before connecting a finance add-on to his AI assistant, a retired engineer wants to know precisely which operations it offers. A general description isn't enough for him, so he looks for the actual names.

The Moneytree plugin for Claude, which brings a user's finances into one place to explore through conversation, names its tools on its Claude marketplace page. There are eight:

- `list-accounts`
- `list-balances`
- `list-categories`
- `list-institutions`
- `list-investments`
- `list-transactions`
- `list-unusual-transactions`
- `list-utilities-insights`

Every name begins with `list-`, and the rest of each name gives its subject: accounts, balances, categories, institutions, investments, transactions, unusual transactions and utilities insights. Transactions appear twice, once in `list-transactions` and once in the separate `list-unusual-transactions`. The engineer can check these eight names against what he wants to ask about, then select "Add to Claude" on the Moneytree page if they cover it.